The Meeting Prep Agent managed-agent template, part of Anthropic's anthropics/financial-services repository, prepares a briefing pack before client meetings and is typically kicked off from a calendar event. The workflow engine of the firm that deploys the template does the triggering. Sample steering events for the agent are provided with the template in the file `steering-examples.json`.